An analyst at a small accounting firm, Fatima, has three wishes. She wants Claude to actually run the calculations it writes, to answer from websites she trusts, and to operate an old desktop bookkeeping program that offers no API. She assumes she must build all three herself.

The Claude Academy course "Tool use with the Messages API" has a group called "Tools Anthropic provides" that covers each need. "Code execution: Claude runs the code it writes" matches the calculations. "Web search: Answers from the sites you trust" matches the research. "Computer use: Automate desktop software with no API" matches the bookkeeping program. Fatima can open the course at academy.claude.com and take these three lessons on code execution, web search and computer use before writing anything home-made.